# What the `tools` array accepts in the beta Claude Messages API

The `tools` body parameter of `POST /v1/messages` is an optional array of definitions for tools the model may use. Tools divide into client tools and server tools. The caller runs a client tool after receiving a `tool_use` block and may report back with a `tool_result` block. A server tool, with web search as one example, follows behavior specific to that tool.

A custom tool is a `BetaTool` object. Alongside it, the array accepts several tool families that carry a date as their version:

| Family | Versions |
|---|---|
| Bash | 20241022, 20250124 |
| Code execution | 20250522, 20250825, 20260120, 20260521 |
| Computer use | 20241022, 20250124, 20251124 |
| Text editor | 20241022, 20250124, 20250429, 20250728 |
| Memory | 20250818 |
| Web search | 20250305, 20260209, 20260318 |
| Web fetch | 20250910, 20260209, 20260309, 20260318 |

Further members include three toolsets: `BetaBrowserToolset20260801` for the browser, `BetaComputerToolset20260801` for the computer, and `BetaMCPToolset` for MCP. The advisor tool is `BetaAdvisorTool20260301`, and the wait tool is `BetaWaitTool20261101`. Tool search exists in a BM25 variant, `BetaToolSearchToolBM25_20251119`, and a regex variant, `BetaToolSearchToolRegex20251119`.

The response shows tool calls in two kinds of block. A `tool_use` block has `id`, `name`, `input`, an optional `caller`, and an optional `toolset_name`. When the call goes to a member of a toolset, `toolset_name` gives the toolset family, as a string of 1 to 64 characters matching `^[a-zA-Z0-9_-]+$`. A call to a server tool such as `advisor`, `web_search` or `web_fetch` arrives as a `server_tool_use` block with `id`, `name`, `input` and an optional `caller`.